A conference-organizing tool lets its speaker-logistics agent sign in to an outside calendar service. The developer adds a "Test connection" button and wires it to a check on the container that holds the logins, and Python reports that the method does not exist there.

In Claude Managed Agents (beta), that container is a vault, and each login inside it is a credential. The validation method, `mcp_oauth_validate`, belongs to credentials, one level below the vault:

```
Python / TypeScript:  client.beta.vaults.credentials.mcp_oauth_validate
Go:                   client.Beta.Vaults.Credentials.McpOauthValidate
```

The vault itself, at `client.beta.vaults`, offers only `create`, `retrieve`, `update`, `list`, `delete` and `archive`. Credentials offer those same six plus the validation method. The button's handler should therefore go through `vaults.credentials`, and the SDK adds the `managed-agents-2026-04-01` beta header to the call.